The MCP connector is a beta feature of the Claude Messages API. It lets Claude call tools that are hosted on a remote MCP server, directly from a Messages API request. Anthropic makes the connection to the MCP server on the server side, so the developer's application describes the server in the request and does not open that connection itself.